**How long a deprecated MCP log feature stays in the specification**

At least twelve months must pass after the release of Model Context Protocol (MCP) revision `2026-07-28` before the server-to-client log message feature becomes eligible for removal from the specification. That minimum period comes from the protocol's feature lifecycle policy. The feature covered by this timeline is MCP Logging, which SEP-2577 marked as deprecated starting with version `2026-07-28`. Until it is removed, its rules remain part of the specification, although it is not recommended for new work.